**Go tool runner: compact once input passes 100k tokens. Pattern? And do I need a flag to stop it firing twice?**

Check the usage of each message as you iterate, and schedule a compaction (a summary that replaces the message history) when it crosses the threshold. In the Anthropic Go SDK, the runner must have been created with `anthropic.AnthropicBetaCompact2026_09_04`, the `compact-2026-09-04` beta, in `Betas`.

```go
for message, err := range runner.All(ctx) {
	if err != nil {
		log.Fatal(err)
	}
	if message.Usage.InputTokens > 100_000 {
		runner.CompactBeforeNextTurn(anthropic.BetaCompactionConfigUnionParam{})
	}
}
```

No guard flag is needed for the compaction response. It comes through `All()` like other messages, but a `CompactBeforeNextTurn()` call made while you're handling that message has no effect, so the threshold doesn't trigger a second compaction.